Jun's company sends all model traffic through an internal LLM gateway, set with the `ANTHROPIC_BASE_URL` environment variable. An old team wiki says agents behind the gateway need an extra variable or they will load every tool definition upfront, and Jun wonders if his new support agent needs it.

The feature in question is tool search in the Claude Agent SDK, which defers tool definitions until the agent searches for them. Behind an `ANTHROPIC_BASE_URL` gateway it is on by default, with nothing to set. A gateway may still reject it, so Jun should try a run through his own gateway.

The wiki describes older behavior. Before Claude Code v2.1.304, the SDK disabled tool search behind such a gateway unless `ENABLE_TOOL_SEARCH` was `true`, `auto`, or `auto:N`. Jun needs one of those values only if he runs a version earlier than v2.1.304.